An analyst at a landing-page builder confirms that a user misused the Claude writing feature, but none of the categories listed in the report describes what happened. The developer who maintains the submission script needs a rule for this.

The report is a Safety Case from Enterprise Frontier Safeguards (EFS) on Amazon Bedrock: a file that automated review puts in the bucket, listing flagged transcripts. To report confirmed misuse, the response in `review-responses/CASE_ID.json` sets `determination` to `violation`. Its `policy_categories` holds the categories that the reviewer confirmed, copied from the Case, up to four of them. When none fits, the category is `other`, so this analyst's response includes:

```json
"determination": "violation",
"policy_categories": ["other"]
```

The other permitted fields are `schema_version`, `case_id`, `submitted_at` and `verdicts`. Adding a field to explain the choice would get the response dropped, and the deadline is 7 calendar days from the Case's arrival.